**I heard Anthropic's sales inbox is now fully automated and Claude just emails prospects back on its own. True?**

No. John Albert, the Anthropic business development rep who took over the sales inbox after joining the company, says personalized customer emails are prepared as drafts, and he reviews and customizes them before sending. The real change is in how much of the labor is set up in advance. In his August 7, 2026 article, Albert recalls spending around 5 hours per day manually answering inbound prospects, often on the same or similar product questions, on top of managing his own book of business. A lot of that work now runs as skills and scheduled tasks in Claude, while the final check and the send remain with him.